# Worked Example: Erratic Events in an Android Zoom App

Suppose a developer embeds the Zoom Meeting SDK in an Android app and finds that it reacts unpredictably during meetings, sometimes performing the same action twice. The Meeting SDK Android runbook in the partner-built Zoom plugin for Claude offers a way through the problem.

The developer begins with the runbook's fast decision tree. Random event behavior, it says, points to listeners attached multiple times or detached too early, so the developer traces where each listener is added and removed.

Next comes the lifecycle order. The runbook has the app initialize the SDK and register event handlers first, then authenticate the SDK session or token, then join or start the meeting or webinar with role-appropriate credentials, and finally handle in-meeting events and network/media state updates. Handler registration belongs to the first step, and the developer checks the app against that sequence.

The event and state checks follow. Callback, promise and event handlers should be idempotent, meaning that running one again produces no additional effect, which avoids duplicate actions. Meeting or session state changes should be correlated with participant identity and role, and reconnect and waiting-room transitions need explicit handling.

Last, the developer reviews cleanup. The runbook says to leave the meeting and release SDK resources cleanly, and to remove listeners and subscriptions during component or app teardown. Its cleanup and upgrade check also says to re-check quarterly version enforcement windows before release updates, so the developer does that before shipping the fix.